**Q: Does the order matter? With self-hosted Claude Managed Agents on my own worker, I send the message first and copy the input files over a moment later.**

Reverse those steps. When your sandboxes run on a worker that you start, the input files should be in the working directory, the folder where the agent keeps its files, before you send the message. The sequence is:

1. Copy the inputs into the working directory.
2. Send the message to the session.
3. Afterward, read the results from that same directory.

No API serves the working directory, so for this setup the directory itself is how files travel in both directions. Kubernetes, Docker Compose and per-session containers each move files in their own way.